**Three.js and Three.js 3D Viewer: telling the two apart**

Two closely related names appear on one page of the Claude marketplace, and they refer to different things. One is a software library, and the other is a plugin that relies on it.

| | Three.js | Three.js 3D Viewer |
|---|---|---|
| Kind of thing | A popular JavaScript library | A plugin for Claude, presented as a demo |
| Job | Rendering 3D graphics in the browser | Generating and displaying 3D scenes, models and animations |
| Relationship | Powers the viewer | Uses the library to render interactive scenes and models |

Three.js supplies the rendering. It is a JavaScript library, called popular in the plugin's listing, and its field is 3D graphics drawn in the browser.

Three.js 3D Viewer is the item that the marketplace lists, at claude.com/marketplace/plugins/threejs-3d-viewer. It is described there as a demo 3D viewer for interactive 3D scenes and models, rendered using Three.js. The listing states its function this way: "Generates and displays 3D scenes, models, and animations directly in the conversation."

The distinction settles which name answers which question. A question about what technology renders the graphics is answered by Three.js, the library. A question about what puts an interactive 3D scene, model or animation into a conversation with Claude is answered by Three.js 3D Viewer, the demo plugin.